**Q: 503 `cmek_key_unreachable`. Retry, or treat as fatal?**

Retry. This 503 error means Anthropic couldn't reach the customer-managed encryption key (CMEK) for the workspace, and the message itself says to try again shortly:

```text
The workspace's customer-managed encryption key could not be reached. Try again shortly. If this continues, check that the key is available in your key management service, or contact Anthropic support.
```

When retries keep failing, open your key management service and confirm that the key is available there. Anthropic support is the other route for an error that continues.

Handle it separately from two other CMEK errors. `cmek_key_disabled` and `cmek_key_network_blocked` are 400 errors that point to a refused call or a network block, and each needs its cause fixed.